**For a September 2026 report I end the range at `2026-09-30T23:59:59Z`. That's the correct way to get the full month, right?**

It isn't. In the Usage and Cost Analytics API (beta), `ending_at` is exclusive, so a calendar month ends at the first instant of the following month. Your timestamp also gets rounded down: without `time_bucket_width` it drops to the hour, 23:00, and the last hour of September is lost. In the Python SDK, all of September looks like this:

```python
client = anthropic.Anthropic()

rows = client.beta.organization.analytics.cost.list(
    starting_at="2026-09-01T00:00:00Z",
    ending_at="2026-10-01T00:00:00Z",
)
```

Nothing from October 1 is counted, since the range stops just before that instant. The usage endpoint treats the two parameters the same way.